One connector and two skills make up a Claude marketplace plugin for working with ads in ChatGPT. The address that the connector reaches is `api.markifact.com`, and the connector itself is called Markifact. The skills are named `getting-started` and `openai-ads`. Together these three pieces are what the marketplace listing shows as included in OpenAI Ads by Markifact.